**Q: What should I put in my prompt so Claude gives me a useful travel comparison spreadsheet?**

Give the Claude app three things up front: the destinations you're considering, when you're traveling, and what matters most to you. Then ask for a comparison spreadsheet and name the dimensions you care about, such as culture, costs, activities, food, relaxation and ideal trip length. A good opening looks like this:

> I'm planning a June vacation leaving from San Francisco, and I'm deciding between 5 destinations: Lisbon, Reykjavik, Dubrovnik, Kyoto, and Oaxaca. Create a comparison spreadsheet covering culture, costs, activities, food, relaxation and ideal trip length. Culture and food matter most to me.

You can add other dimensions to that list if your trip depends on them.